**Q: What needs to go in the pregnancy part of the protocol template in Anthropic's clinical-trial-protocol skill?**

Section 8.3.9 of `FDA-Clinical-Protocol-Template.md` (anthropics/healthcare repository) asks, when applicable, for the study's pregnancy-related policy and procedure. Include appropriate mechanisms for reporting to the Data Coordinating Center (DCC) or the National Institutes of Health (NIH), the Investigational New Drug (IND) or Investigational Device Exemption (IDE) sponsor, study leadership, the Institutional Review Board (IRB) and regulatory agencies. Then give appropriate modifications to study procedures. The template's examples are discontinuing the study intervention while continuing safety follow-up, and requesting permission to follow pregnant women to pregnancy outcome.